A merge proposal on claude.ai invites another organization to join a Team or Enterprise organization's parent organization and share its single sign-on (SSO) configuration. To initiate one, click "Invite" under Merge Organizations, search for and select the organization, and click "Next." Then review the member count and click "Invite." The proposal is emailed to the Admins/Owners of the invited organization under the subject "Parent Organization Update: New Member Organization Proposed," and it must be approved within 14 days.